Rodrigo Castillo, Chief Technology Officer of Commonwealth Bank of Australia, called the bank's strategic partnership with Anthropic "foundational to our success and our strategy to become a global leader in AI innovation in banking." He said Claude's advanced capabilities, together with Anthropic's commitment to safety, are central to the bank's purpose of harnessing AI responsibly. Castillo named fraud prevention and customer service enhancement as critical areas for transformation.